A security-training lab runs a Claude Opus 5.6 agent with backup models listed in server-side `fallbacks`. The developer notices a refusal coming straight back, with no error and no attempt by the backups.

The agent keeps its conversation on a message thread, a beta feature of the Claude Messages API (header `message-threads-2026-08-12`). On a Claude Opus 5.6 or Claude Sonnet 5.6 thread, the API might skip the fallback models without raising an error and return the refusal (`stop_reason: "refusal"`).

To have the fallback models tried, the developer sends the full conversation from the app's own copy with no `thread` field on the request. If the agent is driven by an SDK tool runner that uses a thread, the thread needs to be turned off on that runner.